**Back on Anthropic's Java SDK v2 I avoided `fromEnv()` since it sometimes swapped in a different key than the one I'd coded. Still a risk?**

That behavior was real in v2: a key or token that `fromEnv()` found could go out in addition to the credential set in code, or in its place. Version 3 of the Java SDK removes it. If the builder has a credential (`apiKey`, `authToken` or `configurationProvider`), that one is the only one used, and `fromEnv()` takes no credential from the environment or from a profile on disk. It makes no difference whether you call `fromEnv()` before or after setting it. The method supplies a credential only when the builder has none of its own.